**Decision guide: endpoint types for Claude on Amazon Bedrock and Google Cloud**

From Claude Sonnet 4.5, Claude Haiku 4.5 and Claude Opus 4.5 onward, Amazon Bedrock and Claude Models on Google Cloud (Google managed) offer more than one kind of endpoint. The choice decides how requests are routed and what they cost.

| Platform | Endpoint type | Routing or model scope | Price |
| --- | --- | --- | --- |
| Amazon Bedrock | Global | Dynamic routing for maximum availability | Baseline |
| Amazon Bedrock | Regional | Guaranteed data routing through specific geographic regions | 10 percent premium |
| Google Cloud (Google managed) | Global | Offered from the 4.5 models onward | Baseline |
| Google Cloud (Google managed) | Multi-region | Dynamic routing within a geographic area | 10 percent premium |
| Google Cloud (Google managed) | Regional | Offered for Claude Sonnet 4.6 and earlier models | 10 percent premium |

**Availability is the priority on Bedrock.** Pick a global endpoint, which routes dynamically and avoids the premium.

**Data must follow specific regions on Bedrock.** Pick a regional endpoint and budget 10 percent above the global price.

**Routing should stay inside one geographic area on Google Cloud (Google managed).** A multi-region endpoint does this, also at 10 percent above global. Regional endpoints are an additional option there when the model is Claude Sonnet 4.6 or an earlier one.

The premium applies to Claude 4.5 models and beyond. Both platforms are partner-operated, so the cloud provider invoices you, and its own pricing page holds the official rates to use in an estimate. For comparison, the first-party Claude API is global by default.